**Q: What is the "Getting Started with Claude Design" webinar, and do I have to catch it at a set time?**

No set time applies, because "Getting Started with Claude Design" is an on-demand webinar from Anthropic. It covers three topics. The first is when to use Claude Design, including where it beats a general chat tool and where it doesn't. The second is how to import a company's design system so that outputs stay on brand. The third is how to go from a brief to a final export, shown as a live workflow. The featured speakers are Dan Gearhardt, VP of Transformation at SimpliSafe, and Katie Hill, who works in Product Marketing at Anthropic.